**I assumed the Guru MCP Server gives Claude its own separate pool of company content, different from what our employees see. Is that right?**

Not according to Guru. Its listing in the Claude marketplace says the Guru MCP Server, which connects Anthropic's Claude to a company's knowledge, links Claude to "the same governed context your teams use." In other words, Claude and the company's teams are described as drawing on one shared, governed body of information. Guru claims this arrangement ensures responses with three properties: they are consistent, they are cited, and they are explainable. Those results are the vendor's claim about its own integration, stated in the listing's words as "ensuring consistent, cited, and explainable responses."